A volunteer coordinator at a food bank asks her nephew, a junior developer, whether their Claude-based assistant should write records the moment it decides to. His prototype trusts every tool call without looking at it.

He can add a check between Claude's request and the action. The Claude Cookbook recipe on Pydantic and tool use (April 12, 2024), written in Python for the Claude API with `claude-opus-5-5`, says that defining clear Pydantic models and using them for validation adds an extra layer of reliability and safety when a chatbot saves notes. Pydantic models are Python classes that state the expected fields and types:

```python
from pydantic import BaseModel, EmailStr

class Author(BaseModel):
    name: str
    email: EmailStr
```

When Claude calls the recipe's `save_note` tool, the code first builds Pydantic objects such as this `Author` from the tool input, and only afterward runs the saving function.